**Sending Japanese text to the Claude Messages API**

*First week with the API. Before I send Japanese messages, is there an opt-in step I have to complete?*

You can send them right away, because multilingual support is always on in the Messages API, for all models. For a production app, state the response language in the system prompt, which keeps the instruction stable across every turn. With the Python SDK:

```python
client = anthropic.Anthropic()

message = client.messages.create(
    model="claude-opus-5-6",
    max_tokens=1024,
    system="Always respond in Japanese, regardless of the language the user writes in.",
    messages=[{"role": "user", "content": "パスワードをリセットするには？"}],
)

print(message.content)
```

The `system` line only chooses the output language, and it doesn't enable anything. Submit Japanese in its native script, as above, rather than transliterated.